A market-research firm's Python agent tabulates large surveys. It answers each slow tabulation call straight away and posts the tables minutes later, all through `client.messages.create`. Now the team wants a backup model handled on the server side, and it wonders whether that can coexist with the delayed results.

It can. The delayed results are async tools on the Claude Messages API: a `tool_result` with `status: "running"`, a later final result, and the wait tool declared in `tools`. The new wish points to server-side `fallbacks`, a beta feature. To use the two together, switch the request to `client.beta.messages.create` and send the beta header that belongs to `fallbacks`.

The beta call and the header are there only for the added feature. Async tools by themselves need neither, so the firm's other agents can stay on `client.messages.create`. Fallback models have their own rule when combined with async tools, which the team should check first.